**Q: To chase a bug I need a single Claude Managed Agents session with a trimmed tool list and another model. Will other sessions on that agent be affected?**

Not if you use a session override. Claude Managed Agents (beta) lets one session replace `model`, `system`, `tools`, `mcp_servers` or `skills` while the agent, the stored reusable configuration, stays as it was.

Watch the model swap, though. An overriding `model` replaces the agent's whole `model` object, so the agent's `effort` setting does not come along. If the debugging run needs a particular effort level, put it in the override's own `model` object:

```json
{"id": "claude-sonnet-5-6", "effort": "high"}
```